**Should my payment tool accept the payee as a parameter?**

*I've built plenty of APIs, and passing the payee directly feels cleanest. On the Claude API, is there a reason not to let Claude fill in the payee, address or URL for a risky tool?*

Yes. Don't use a value like that straight from Claude's call, because tool output can carry attacker-written text (prompt injection) that tries to redirect Claude. You have two safer designs:

- Let the tool accept an ID, then look up the payee, address or URL in your own records.
- Accept the value, but check it against a list that your application keeps.

An `issue_refund` tool that takes only the refund's ID follows the first design: the amount and payee come from your record of that refund. Injected text can still sway which listed value gets used and when.